An alarm goes off at a gardening-advice company: a new memory store has appeared in its Claude Managed Agents setup, and no log line in the app shows anyone creating it. The alarm compares incoming notices against the app's own requests.

The comparison rests on a wrong assumption about the webhook `memory_store.created`. It fires when you create a memory store, and also when an Anthropic-operated process clones one of your stores. An event with no matching request can therefore be a clone, and the handler should fetch the store for its current state before raising an alert.

Archival counts have a similar subtlety. `memory_store.archived` fires when a store is archived, but re-archiving a store that is already archived emits nothing, so archive requests can outnumber archive events. Both types are chosen per endpoint in the Console under Manage -> Webhooks, and events emitted before subscribing are never delivered.